Contacting support is the option that Claude Platform offers to developers who encounter any issues during migration to a newer Claude model. It is one of four help resources listed with Anthropic's migration guides, which cover Claude Fable 5.2, Claude Mythos 5.2, Claude Opus 5.6, Claude Sonnet 5.6 and Claude Haiku 5.5. The other three are reference material: the API overview gives detailed specifications, the Models overview gives performance comparisons, and the Claude Platform release notes give API updates.